A regulatory monitor has to separate the few relevant publications from a constant stream, since regulators publish all the time and most of that output is irrelevant to any given user. To surface signal instead of noise, the Regulatory Counsel Plugin (`regulatory-legal`) in anthropics/claude-for-legal first learns what "material" means for the person using it, along with which regulators to watch, and it indexes that person's policy library. This setup work is done by the plugin's `cold-start-interview` skill.